**Q: Our settings page has a tab named after the webhook system behind it. I suspect Anthropic's frontend-design skill would say to rename it to something users recognize. Am I reading that correctly?**

Yes, and the skill uses almost exactly your case as its example: "A user manages notifications, not webhook config."

The frontend-design skill, which lives in the claude-plugins-official repository, says interface copy should be written from the end user's perspective. Things are to be named in simple language, according to what users will understand. How the system is built should not supply the name. Applied to your page, if the tab is where people control the notifications they get, the skill's guidance points to calling it notifications, even though webhooks do the work underneath.